# Errors and Validation in Node/TypeScript MCP Servers

Error handling comes up at several levels in the Node/TypeScript guide that Anthropic publishes in the mcp-builder skill of its anthropics/skills repository. The guide covers v1 of the MCP TypeScript SDK and is intended only for projects that already use v1.

At the level of design, the guide's strategic checklist says error messages should guide agents toward correct usage. The same checklist asks for human-readable identifiers where appropriate, response formats optimized for agent context efficiency, tool names that follow natural task subdivisions, and tools that enable complete workflows instead of only wrapping API endpoints.

For tool input, the implementation quality checklist requires Zod schemas for runtime validation, with `.strict()` enforced, proper constraints and descriptive error messages. Tool descriptions carry explicit input/output types, examples of return values and complete schema documentation. Error messages in general should be clear, actionable and educational.

Resources, which expose data by URI, check their input in the handler. In the guide's document example, a regular expression extracts the parameter, and a URI that does not match causes a thrown error:

```typescript
const match = uri.match(/^file:\/\/documents\/(.+)$/);
if (!match) {
  throw new Error("Invalid URI format");
}
```

When the URI does match, the handler loads the document and returns an object whose `contents` array holds an entry with `uri`, `mimeType` and `text`.

Structurally, the guide wants error handling logic centralized in utility functions. This belongs to a wider requirement that code prioritize composability and reuse, which also covers helper functions for operations used by multiple tools, shared API clients for HTTP requests, business logic in dedicated functions that can be composed, and shared markdown or JSON field selection and formatting.